**`GITHUB_TOKEN` in the Claude Managed Agents cookbooks**

`GITHUB_TOKEN` is an extra environment variable, needed on top of `ANTHROPIC_API_KEY`, for three parts of the Claude Managed Agents cookbooks in anthropics/claude-cookbooks:

- the orchestrate-to-PR sidebar in `CMA_orchestrate_issue_to_pr.ipynb`
- the vault-backed MCP example in `CMA_operate_in_production.ipynb`
- the notebook `CMA_use_skills_from_a_repo.ipynb`

A fine-grained personal access token (PAT) with public-repo read access is enough for all three. Claude Managed Agents is Anthropic's hosted runtime for stateful, tool-using agents.